Prompt caching on Claude Fable 5.1 is billed at three rates per million tokens (MTok). Writing to the 5-minute cache costs $12.50 / MTok, writing to the 1-hour cache costs $20 / MTok, and reading from the cache costs $0.25 / MTok. The read price equals 2.5% of the model's $10 / MTok base input price. That percentage is not universal across Claude models, since cache read pricing differs from one model to another.